`search-discovery`, a skill of the shopping agent in Anthropic's `anthropics/commerce-agents` repository, tells the agent what to extract before it searches. The agent is to take the budget, the recipient, dates, sizes, intended use and dealbreakers from two places, the customer's message and the profile it was given, and apply them. It is told not to read those constraints back to the customer. The results themselves should show that the constraints were applied.